Jumping to a particular moment in a Claude Managed Agents (beta) session can start from a picture of the session's activity laid out over time. You zoom the overview, then pick a mark to land on its event. For multiagent sessions the overview has one lane per thread, and picking a lane switches the view to that thread. This part of the Claude Console's session viewer is called the timeline minimap.